Emem, the signed-in memory plugin for AI agents in the Claude marketplace, keeps three kinds of material private to the user's account, according to its listing: notes, files and observations. For files the listing adds a further option. They can stay on the user's own machine, and in that case only their tokens are sent.